**Besides a chat message, what can my Rust code send into a running Claude Managed Agents session?**

Look at `BetaManagedAgentsEventParams` in `anthropic::types::beta::sessions::events`, part of the beta Managed Agents API. It has constructors for the events that a client sends:

- `user_message(text)` adds a user turn.
- `user_tool_confirmation(id, decision)` answers a tool call that is paused for approval, with an allow or deny decision.
- `user_custom_tool_result(id, output)` returns the output of a custom tool, which is a tool that your own code runs.

```rust
use anthropic::types::beta::sessions::events::{
    BetaManagedAgentsEventParams as UserEvent,
    BetaManagedAgentsUserToolConfirmationResult as Decision,
};

let turn = UserEvent::user_message("Add a unit test for the parser");
let answer = UserEvent::user_tool_confirmation(&call.id, Decision::Deny);
let reply = UserEvent::user_custom_tool_result(&call.id, output);
```

The `id` in the last two is the tool call's `id`. Post any of them through `client.beta().sessions().events().send(...)`.